**How to Write a Fast Frame Callback for the Zoom Windows Meeting SDK**

The Zoom Windows Meeting SDK hands each raw video frame to `onRawDataFrameReceived(YUVRawDataI420* data)`, a method of the renderer delegate, which is the object implementing `IZoomSDKRendererDelegate`. These steps follow the raw video capture guide in the Zoom plugin for Claude, found in Anthropic's knowledge-work-plugins repository.

**Step 1: Keep slow work out.** Official documentation, as the guide quotes it, warns that heavy operations inside the raw data callbacks may cause delayed or lost data.

**Step 2: Copy the frame and return.** Record the dimensions, copy the bytes and queue the copy for another thread:

```cpp
void onRawDataFrameReceived(YUVRawDataI420* data) {
    // Fast: Copy to queue and return immediately
    Frame copy;
    copy.width = data->GetStreamWidth();
    copy.height = data->GetStreamHeight();
    memcpy(copy.buffer, data->GetYBuffer(), data->GetBufferLen());
    frameQueue.enqueue(copy);  // Let separate thread process
    
    // DON'T: Heavy processing here
    // EncodeH264(data);  // Blocks callback!
    // SaveToNetwork(data);  // Too slow!
}
```

The `memcpy` starts at the pointer returned by `GetYBuffer()` and takes `GetBufferLen()` bytes. The two commented-out calls show what does not belong here: encoding to H.264 blocks the callback, and a network save takes too long.

**Step 3: Reduce the load if frames drop.** The guide lists four remedies for performance problems. Two of them, processing in a separate thread and using a frame queue or buffer, are already part of the pattern above. A third is to lower the resolution:

```cpp
videoHelper->setRawDataResolution(ZoomSDKResolution_360P);
```

The fourth applies when processing is slow: skip frames and handle only every 2nd or 3rd one.